A gym-management platform keeps its own account numbers for each gym. While wiring up per-gym Claude billing, a developer copies one of those internal numbers into the `anthropic-user-profile-id` header. The Claude API replies with 400 `invalid_request_error` and gives no error code to look up.

The header belongs to linked billing (beta), in which a customer's Claude organization is connected to one of the app's user profiles. Its value has to be the ID of a user profile in the developer's organization. The API returns this 400 in two cases: the ID is malformed, or it doesn't match any of that organization's user profiles.

To fix the request, the developer looks up the user profile ID for that gym and sends it in the header in place of the internal account number.